`/eval-builder`, in public beta in Claude Code, needs a full clone of a Git repository whose history includes bug fixes or reverts. Code review evals, which test `/code-review` on past pull requests, add two conditions. The session model that runs and scores the reviews must be one other than Claude Opus 5, such as Claude Opus 5.5. On native Windows, code review evals also require Git Bash.